An olympiad coach hands one geometry problem to an automated solver and asks himself how many independent attempts ought to run side by side. He has installed the math-olympiad plugin for Claude Code:

```
/plugin install math-olympiad@claude-plugins-official
```

The plugin's `model_tier_defaults.md` sets the number of parallel solvers, the attempts made at the same problem at once, by model tier. The default is 12 for Haiku, 6 for Sonnet and 4 for Opus. The largest number goes to the tier whose single attempts the file treats as weakest: Haiku gets a "wide fan" because "each individual solve is weaker, so cast a wider net." If the coach runs the skill on Haiku he should expect twelve solvers, twice the Sonnet count and three times the Opus count.